Wanting an internal trial first, the makers of a sales-call coaching product restricted who could connect a Claude organization to their own company. Now colleagues and outsiders alike fail, each landing back in the product with `error=access_denied`.

The restriction is the cause. For linked billing, a beta feature of Claude Platform OAuth, an app whose **Who can link** setting reads "only" after the developer's organization name can't be linked by anybody, colleagues included.

The repair takes two steps on the app's **Settings** tab: select **Any Claude user**, then click **Save changes**. The error text gives no hint of this, because `error_description` reads `the user declined the request` here just as it does after a click on **Cancel**. For that reason the setting is among the first things to inspect when `access_denied` appears, before asking anyone about their account or role.